**What URL identifies the signer of an EKS pod's token?**

Anthropic has to know which issuer signs the tokens projected into EKS pods before those pods can use Claude API Workload Identity Federation. That issuer is an OIDC URL belonging to one cluster alone, shaped like `https://oidc.eks.us-west-2.amazonaws.com/id/6FA42E7BFDE8549CB...`, and it gets registered as a federation issuer. Looking it up begins the cluster configuration, using the AWS CLI:

```bash
aws eks describe-cluster --name <cluster-name> --query "cluster.identity.oidc.issuer" --output text
```